**`getSDKVersion`, `exportLog`, `cleanAllExportedLogs` and `IVideoSDKVector`**

`getSDKVersion()`, `exportLog()` and `cleanAllExportedLogs()` are the utility methods of `IZoomVideoSDK`, the main interface of the Zoom Video SDK for Linux. The first two return `const zchar_t*`, and the third returns `ZoomVideoSDKErrors`. None of them takes an argument. The SDK also has a utility class, `IVideoSDKVector`, which is its vector collection.

```cpp
// Utilities
virtual const zchar_t* getSDKVersion() = 0;
virtual const zchar_t* exportLog() = 0;
virtual ZoomVideoSDKErrors cleanAllExportedLogs() = 0;
```